An existing key can't be upgraded to read Claude Academy enrollments (members' records in Anthropic's courses on using Claude), because the required scope can't be added to it. Instead, ask the primary owner of your Claude Enterprise organization to create a key in claude.ai, in the same organization whose records you want, since a key reads only the organization it was created in. What you are asking for is an Enterprise Admin API key with the `read:academy` scope. Organizations with HIPAA readiness enabled can't use the enrollments endpoint.